**Decision guide: where a Security posture field goes in an OCSF event**

Security teams that read Security posture activities from Anthropic's Compliance API can convert them to the Open Cybersecurity Schema Framework (OCSF), an open schema for security events. The conversion follows Anthropic's documented mapping for OCSF 1.6.0 and runs in your own pipeline, between reading an activity and storing it. For each field on an activity, ask these questions in order.

1. **Is the field missing or `null`?** If so, omit the OCSF attribute altogether.

2. **Is it one of the identifying fields?** Three of them land in `metadata` with no change to their values: `id` becomes `metadata.uid`, `type` becomes `metadata.event_code`, and `organization_uuid` becomes `metadata.tenant_uid`. The similarly named `organization_id` goes elsewhere, to `unmapped.organization_id`, also unchanged.

3. **Does it belong to the `actor` object?** OCSF carries `actor` in a profile, which is an optional set of attributes. That profile is named `host`, so add `host` to `metadata.profiles`. The kind of actor, `actor.type`, is copied as is to `unmapped.actor.type`.

4. **Is it `action` on an `org_security_control_attestation_updated` activity?** This field has two destinations. It determines `activity_id`, and its original value is also kept in `unmapped.action`. The second copy is needed because `changed` and `renewed` both become `activity_id` `3` (Update), and the number alone cannot tell them apart.

5. **Does the mapping name an OCSF attribute for it?** Use that attribute.

6. **Does it have no OCSF attribute at all?** Place it in the `unmapped` object under the name it has in the Activity Feed. The same rule covers fields that your handler has never seen, so an unfamiliar field is kept in `unmapped` and is not dropped.